**Why does a "Yes" for Amazon Bedrock not settle things for Claude Mythos 5.2? Bedrock is Bedrock, surely.**

The general Bedrock status describes the platform as a whole, and these models reach only part of it. Amazon Bedrock serves Claude Mythos 5.2 and Claude Fable 5.2 on one endpoint, `bedrock-runtime`, and that endpoint is missing some features. A capability can therefore be generally available on Bedrock and still be absent for these two models.

To find out what you actually get, open the documentation page for `bedrock-runtime`, which lists what the endpoint lacks. Automatic prompt caching has its own known rule: on that endpoint a top-level `cache_control` returns a 400, so use explicit breakpoints instead.